If engineers or unrelated jobs can open the record of what Terraform manages on Claude Platform, access is too wide; read access should belong to the applying pipeline alone. With Anthropic's Terraform provider, that restriction goes together with locking, access control, access logging, versioning and encryption. The storage that should provide all of this for the state is a remote backend.